**Sorting loop settings from request settings**

A snow removal company's dispatch tool asks Claude which towns need plows tonight. Its Go developer has four settings in hand: the model, the token limit, the conversation, and a limit on how many rounds the tool loop may take. She tries to place all four side by side in one flat literal.

For the beta tool runner in the Anthropic Go SDK, `anthropic.BetaToolRunnerParams` has two levels. The request itself is nested under `BetaMessageNewParams`, while the runner's own setting, `MaxIterations`, stays at the top:

```go
params := anthropic.BetaToolRunnerParams{
    BetaMessageNewParams: anthropic.BetaMessageNewParams{
        Model:     "claude-opus-5-6",
        MaxTokens: 16000,
        Messages: []anthropic.BetaMessageParam{
            anthropic.NewBetaUserMessage(anthropic.NewBetaTextBlock("Which towns need plows tonight?")),
        },
    },
    MaxIterations: 5,
}
```

`Model`, `MaxTokens` and `Messages` belong to the inner struct. The whole value is the second argument of `client.Beta.Messages.NewToolRunner`.